"Stream-first" is the ordering rule for Claude Managed Agents sessions (beta namespace in the PHP SDK): open the session's event stream, and only then send the `user.message` event. The rule exists because the stream delivers only those events that occur after it has opened.

```php
$streamingClient = new GuzzleHttp\Client(['stream' => true]);

// 1. Open the stream
$stream = $client->beta->sessions->events->streamStream(
    $session->id,
    requestOptions: ['transporter' => $streamingClient],
);

// 2. Send the message
$client->beta->sessions->events->send(
    $session->id,
    events: [[
        'type' => 'user.message',
        'content' => [['type' => 'text', 'text' => 'Summarize the repo README']],
    ]],
);
```